**Question:** First week on the job, and I've been asked to pull our roles, groups and org settings out of the Compliance API for an internal dashboard. What should I request from whoever makes the key?

**Answer:** Ask for a Compliance Access Key with the `read:compliance_org_data` scope. That scope covers the endpoints for organizations, roles, groups, and effective organization settings. The primary owner or an organization owner creates the key in claude.ai. A Console Admin API key from Claude Console can't carry this scope and receives a 403 from those endpoints. If the dashboard also needs to show who is in each group, request `read:compliance_user_data` as well, since the group members and users endpoints sit under that scope.